**Q: We use a few different coding tools on my team and we've settled on one shared instructions file, AGENTS.md. A new hire wants to try Claude Code. Do I need to make a duplicate for it, or walk them through some setup first?**

According to Anthropic, you need neither. Claude Code reads AGENTS.md when a project has no CLAUDE.md, so a team that keeps one instructions file for several coding tools doesn't need a second copy. Anthropic also says there is nothing to set up when someone opens the project for the first time. Your new hire does need a version that supports this: Claude Code 2.1.277 or later, or 2.1.281 or later in some setups, such as on Amazon Bedrock or with telemetry off.